A developer at a fitness app notices that the members' home screen loads more slowly as the user base grows. She suspects one short function but can't see the flaw.

Anthropic's article "Optimize code performance quickly" (October 6, 2025) illustrates a similar case with Claude.ai. A user writes, "This function is slowing down our user dashboard. How can I make it faster?" and pastes a 20-line function with nested loops. In the illustrative reply, Claude finds two main bottlenecks. The nested loop creates O(n²) complexity, meaning the work grows with the square of the input size, and a database call is made inside the inner loop. Claude then offers an optimized version that uses a single query and a hash map lookup, where a hash map is a structure that retrieves values by key. She can paste her own function into Claude.ai and ask the same question.